**I'm new to this. The Claude federation rule wants a `sub` value for my Google service account, but all I know is its email. How do I get the number?**

Ask gcloud for the account's `uniqueId`:

```bash
gcloud iam service-accounts describe inference-worker@my-project.iam.gserviceaccount.com --format='value(uniqueId)'
```

Swap in your own service account's email address. The value you get is the numeric unique ID, which Google places in the `sub` claim of the identity tokens it signs for that account. Put it in `claims.sub` in the `match` block of your Claude Platform federation rule, the Workload Identity Federation resource that binds a Google service account to an Anthropic one. Set `claims.email` next to it so that both have to match.